Orchard managers chat with a pest-control planning agent that a developer built in Rust on `claude-opus-5-6`. When a declined request is picked up by a second model, the agent's code runs every action it finds in the reply and appends the whole reply to the history.

Both steps need a cleanup first. The agent uses server-side `fallbacks`, a beta feature of the Claude API. A response that fell back can contain a `fallback` block, found with `block.kind() == "fallback"`, and any thinking or tool calls ahead of it belong to the refusing model.

The order in the beta Rust SDK is:

1. Locate the `fallback` block in `message.content`.
2. Delete the thinking and tool calls that precede it.
3. Leave the `fallback` block where it is.
4. Call `tool_uses()` to get the calls to run, or `params.add_message(message)` to extend the conversation.